Access Transparency approval from Anthropic is one of the organization-level conditions for setting up customer-managed encryption keys (CMEK) with Azure Key Vault. The other two are that CMEK is turned on for your Anthropic organization and that the Compliance API is on. The person doing the setup also needs the right role: Organization Admin on Claude Platform, or Owner or Primary Owner on Claude Enterprise.